Down 14%, then up 21%: consecutive upgrades in one model family changed cost per solved task in opposite directions. Anthropic measured both steps on 478 SWE-bench Pro coding problems, a subset whose scores cannot be compared with the public leaderboard, at shipped defaults and with Claude Platform customer billing. The cheaper step left the share of solved tasks unchanged and was Claude Opus 4.7 to Claude Opus 4.8 (one run each). The dearer step bought 12 more points of solved tasks and was Claude Opus 4.8 to Claude Opus 5 (two runs).